Ben builds a children's storytelling app on the Zoom Video SDK for Web, and he wants to plug his own processing step into the media and take it out again when the story ends. He also has to know first whether that is supported.

The Stream object manages processors. `createProcessor(params)` creates one and returns `Promise<Processor>`. `addProcessor(processor)` adds it and `removeProcessor(processor)` removes it; both return `Promise<"">`, a promise that resolves to an empty string. Support is checked separately for each kind of media with three boolean methods: `isSupportVideoProcessor()`, `isSupportAudioProcessor()` and `isSupportShareProcessor()`.

```typescript
if (stream.isSupportVideoProcessor()) {
  const processor = await stream.createProcessor(params);
  await stream.addProcessor(processor);
  // later
  await stream.removeProcessor(processor);
}
```